On her second day as IT administrator for a university press, Noor is told to "just ask Claude" how many staff were active last month, but she cannot find where such questions go. The place is analytics chat, the Enterprise plan feature in which Claude answers plain-language questions about an organization's usage. It sits inside the analytics dashboard and takes three steps to reach:

1. Sign in to your Claude account.
2. Click your name in the lower-left corner and select "Analytics."
3. Click the "Analytics Chat" tab.

Noor needs the same permissions as for the rest of the analytics dashboard. If she can see the All activity view under Analytics, she has them, and she can type "Show me daily, weekly, and monthly active users."